**Claude Science desktop app on a Max plan: which terms cover my data?**

On Pro and Max plans, three things apply to your use of Claude Science: Anthropic's Consumer Terms of Service, the Anthropic Privacy Policy, and your own Claude privacy settings, which you'll find in the Settings panel. The Commercial Terms of Service, with their clause that Anthropic may not train models on Customer Content, are the terms for Team and Enterprise plans, so as a Max subscriber read the consumer documents and check your privacy settings. The standalone desktop app has closed (access ended December 16, 2026, or January 8, 2027 for Enterprise), and Claude Science is now in Claude.